**We record calls with Fathom. That's one of the servers bundled with Anthropic's sales plugin, isn't it?**

It isn't bundled, though it is named as an option. In the sales plugin from Anthropic's knowledge-work-plugins repository, call recording and transcript tools belong to the conversation intelligence category, whose shared placeholder is `~~conversation intelligence`. The included servers there are Gong, Fireflies, Zoom and Otter.ai. Fathom sits in the list of other options, alongside Granola and Chorus. The plugin's skills refer to a category rather than to a particular product, so any connector in the conversation intelligence category works with them.